**Questions and Answers for Rust Developers: Rust Analyzer LSP in Claude Code**

*I use rust-analyzer in my editor. Does the Claude Code plugin run a different engine?*

No. The Claude plugin marketplace listing for Rust Analyzer LSP says that the plugin relies on the same rust-analyzer engine found in major editors. It names VS Code, Vim and Emacs among them. Rust-analyzer is the official Rust language server, a program that supplies code analysis to development tools.

*How is it installed?*

The listing gives rustup, Homebrew or a package manager as the ways to install.

*When does it become active?*

Activation is automatic once installation is complete, and it happens when you are working with Rust files.

*Does it support changing code as well as reading it?*

Yes. Refactoring operations are supported, and formatting with rustfmt, the Rust code formatter, is integrated. For reading code, the plugin offers navigation of .rs files, which is the extension for Rust source.

*What would I say to Claude to use it?*

The listing's examples are ordinary sentences. For navigation, you could ask Claude to "go to the definition of this struct" or to "find all references to this function". To look for warnings from clippy, the Rust linter, the example is "check for clippy warnings in my project". The broadest of the four sample requests is "analyze this Rust code".